The `budget-impact` slash command in the chief of staff agent, a Claude Agent SDK recipe in anthropics/claude-cookbooks, ends with instructions about the shape of the answer. Claude is told to organize the response into clear sections, to give specific numbers, and to add a final recommendation. The closing line is:

```
Format the response with clear sections and specific numbers. Include a final recommendation.
```